A podcast producer interviews guests in Zoom webinars and wants the sessions captured locally. The contractor building her recording tool needs to know which permission goes with the call that fetches the credential for joining.

That call is the Zoom endpoint "Get a webinar's join token for local recording". The Zoom plugin in Anthropic's knowledge-work-plugins repository covers it in `skills/oauth/references/granular-scopes.md`, a reference that matches Zoom API endpoints to granular scopes, their OAuth permission strings. According to the reference, the endpoint has two scopes:

```
webinar:read:local_recording_token
webinar:read:local_recording_token:admin
```

Most webinar endpoints in the same table also have a scope ending in `:master`, but none is listed for this one. The contractor keeps it apart from `webinar:read:live_streaming_token`, which belongs to the join token for live streaming.